Vetted research on as many as three meeting topics can lead the Talking Points of a client review prep document, shown as it was returned. Every request sends just the topic, so no client data reaches the research platform (Capital Group, for example). Where a topic or a connector is missing, the document stays silent about research from that platform. The reading is done by the `research-read` subagent on behalf of `/pre-meeting`, a skill in Anthropic's Claude for Financial Advisors plugin that lists the platform as data source 9.